A toy manufacturer has two organizations on Claude Platform on AWS, one for trials and one for daily work. The developer of an internal design-brief generator hopes to rehearse with the production bucket in the trial organization, disconnect it, and reconnect it in the other.

Enterprise Frontier Safeguards (EFS, in beta) doesn't leave room for that handover. As soon as a workspace uses your bucket, the bucket is tied to that workspace's organization, and you can't delete its storage destination. Treat the tie as permanent, and plan on one Anthropic organization per bucket.

In practice, the developer should decide which organization owns the production bucket before selecting it under a workspace's **Sealed Safety Data storage** and **Safety Case and Transcript storage** settings on the Data retention page. A rehearsal in the trial organization needs a different bucket.